The medalist-rating-analyzer skill in the Morningstar plugin for Claude analyzes a fund's Morningstar Medalist Rating. It works from live Morningstar MCP data, and pillar scores are part of what it covers. The skill is used when a user asks to rate, analyze or look up a specific fund, which can be identified by ticker, name or Morningstar ID.